Marcus, a sales rep, asks his search assistant about a customer account and finds that his customer database isn't hooked up. Only one app is connected so far.

Anthropic's Enterprise Search plugin covers this in its source-management skill. When someone searches with few or no sources connected, the skill tells Claude to list the connected ones and suggest adding more in MCP settings, because more sources give more complete results. When the user asks about a specific tool that is missing, Claude's message follows this template:

```
[Tool name] isn't currently connected. To add it:
1. Open your MCP settings
2. Add the [tool] MCP server configuration
3. Authenticate when prompted

Once connected, it will be automatically included in future searches.
```

Marcus follows those three steps for his CRM, and later searches include it automatically.